`git push origin <branch>` is the form to use for pushing your own commits while a Claude Code watch, started by `/ship` or `/steward`, is working on your pull request. It names both the remote and the branch:

```shell
git push origin <branch>
```

Commands that change git's settings, such as `git push -u` or `git branch -u`, end the watch. Any commits that you haven't pushed can go up with the next push that Claude makes.